**`/fast` on Claude Models on Google Cloud**

`/fast` is the Claude Code command for fast mode. Claude Code 2.1.352 (December 17, 2026) added it on Claude Models on Google Cloud (Anthropic managed) for Opus 5.5 and the newest Fable. Claude Desktop was excluded from the addition. If fast mode is refused, Claude Code falls back to standard speed.

```
/fast
```